**Does all of Claude's visual and interactive content go through outside companies?**

I've been treating maps, images and interactive inputs as one bundle that shares data with Google or Microsoft. Correct?

**Answer:** Only partly. Interactive inputs in Claude don't involve third-party services at all. The sharing applies to the other features: maps and weather content are powered by Google Maps, and image results are powered by Bing Image Search, so some data goes to those services when the features are active. Maps and image search results are enabled by default on Claude Team plans. On Enterprise plans they are off by default, and an Owner or Primary Owner can enable them in Organization settings > Capabilities.